**Q: My MCP server sent model preferences with a sampling request, and the client used some other model anyway. I assumed clients had to comply. Should I file a bug?**

That behavior is allowed. In Model Context Protocol (MCP) version 2026-07-28, `ModelPreferences`, the object a server attaches to `sampling/createMessage` to describe the model it would like, is always advisory. The client MAY ignore it. The client also decides how to interpret the preferences and how to weigh them against other considerations, and it has full discretion over which model to select. To learn what was actually used, read the required `model` field of the returned `CreateMessageResult`, which names the model that generated the message. `ModelPreferences` is deprecated as of protocol version 2026-07-28 (SEP-2577) and remains in the specification for at least twelve months.